**Does the research-agent demo's pdf skill want one library for a PDF's text and a different one for its tables?**

No, one library covers both. The quick reference table of the `pdf` skill in the research-agent demo (anthropics/claude-agent-sdk-demos) names pdfplumber as the best tool for extracting text, with `page.extract_text()`, and also as the best tool for extracting tables, with `page.extract_tables()`. Both methods are called on the pages of a document opened with `pdfplumber.open`:

```python
import pdfplumber

with pdfplumber.open("document.pdf") as pdf:
    for page in pdf.pages:
        text = page.extract_text()
        tables = page.extract_tables()
```